**What exact block shape does the Anthropic Python SDK's `count_tokens` want for an image?**

An `image` content block with a `base64` source, placed in the user message next to any text blocks. Encode the raw bytes first; here `data` holds the bytes of a JPEG:

```python
import base64

image_data = base64.standard_b64encode(data).decode("utf-8")

client = anthropic.Anthropic()
response = client.messages.count_tokens(
    model="claude-opus-5-6",
    messages=[
        {
            "role": "user",
            "content": [
                {
                    "type": "image",
                    "source": {
                        "type": "base64",
                        "media_type": "image/jpeg",
                        "data": image_data,
                    },
                },
                {"type": "text", "text": "Describe this image"},
            ],
        }
    ],
)
print(response.json())
```

The response gives the total input tokens. Base64 is required for counting: Claude's token counting endpoint returns an `invalid_request_error` for image blocks with a `url` or `file` source.